To let someone watch a Claude Managed Agents run as it happens, print `https://platform.claude.com/workspaces/default/agents/sessions/{session.id}` with their workspace slug swapped in for `default`. For conversational and Outcome agents, each invocation opens the event stream before sending the kickoff, then loops until it sees `session.status_terminated` or a `session.status_idle` whose `stop_reason` is not `requires_action`. Earlier in the invocation, the saved agent and environment IDs are read from configuration. The session itself comes from this call, shown in Python form:

```python
sessions.create(
    agent=AGENT_ID,
    environment_id=ENV_ID,
    async_tools={"type": "enabled"},
    resources=[...],
    vault_ids=[...],
)
```